**Will Anthropic reject our EFS workspace if we never set up a customer-managed key?**

Not for that reason. A workspace that uses customer-owned storage under Enterprise Frontier Safeguards (EFS, in beta) doesn't require a customer-managed key. Anthropic does strongly recommend one.

Keep two keys apart when you weigh this. Your Amazon S3 bucket has its own KMS key, which you create with the bucket and which Anthropic checks along with the bucket and the roles for Sealed Safety Data. The customer-managed key for the workspace is the optional one. The question to settle is what it adds beyond the bucket's own KMS key, so review that before deciding to go without it.